To assemble a new outreach sequence from nothing, a Reply.io user can work through Claude: create the sequence, add its email and LinkedIn steps, add A/B variants, and set schedules and sending accounts. The plugin that makes this possible, by connecting the Reply.io account to Claude, is listed in the Claude marketplace as Reply.io MCP for Claude.